**Defaults for a pairwise judge**

A pairwise judge is the model that picks the better of two candidate outputs in an eval of a Claude-powered app. It has three defaults. First, which candidate is labelled A and which B is randomized on every case. Second, the judge may answer `tie` or `both_bad` instead of being forced to name a winner. Third, the judge's system prompt treats both candidates as untrusted data, not as instructions.